Two colleagues at a game studio set up Claude Code on the same day. Mei can install plugins from the official catalog right away, while Jonas, who has only worked through the VS Code extension, finds it missing.

The catalog is the `claude-plugins-official` marketplace. Claude Code normally registers it on its own the first time an interactive terminal session starts. Jonas has used only the VS Code extension, so that step hasn't run for him.

A terminal session doesn't guarantee registration either. Claude Code skips or defers it in three cases:

* A policy blocks the source.
* `CLAUDE_CODE_DISABLE_OFFICIAL_MARKETPLACE_AUTOINSTALL` is set.
* An earlier attempt failed and is waiting to retry.

Jonas can add the marketplace himself in a session with `/plugin marketplace add anthropics/claude-plugins-official`.